`tool.success` on a Claude for M365 `agent.tool_execution` span does not always turn `false` when a user declines an approval card. For a tool recorded with `tool.accept_decision` `deferred`, a decline during the run usually ends the call with `tool.success` `false` and `tool.error_type` `user_rejected`. Tools recorded as `auto_accept` can ask mid-run as well, for example `update_instructions`, which changes the user's saved instructions, and `update_setting`, which changes a setting such as web search. After a decline of one of those changes, `tool.success` is still `true`, and `tool.output` holds the outcome.